Finding out which Claude surface drives an organization's spend means grouping the Claude API's beta cost report (`/v1/organizations/analytics/cost`) by product. Claude Tag, Claude's Slack product, appears as `claude_tag`, and work Claude Security runs for the organization appears as `cc_security_autopatch`. Other labels include `claude_code`, `chat`, `cowork`, `chat_cowork_unified`, `claude_design`, `claude_in_chrome`, `office_agent`, `claude_meetings` and `science`. Usage with no known surface may show as null or, in some cases, as "other". These labels arrive in `group.product`, which stays null when product is not part of `group_by[]`.